# Worked example: setting up every shortcut to Claude for iOS

Marta uses Claude for iOS throughout the day to draft messages, and she wants to reach it with fewer steps. Her device runs iOS 18, which meets the requirement of iOS 18 and above for these shortcuts.

She starts in the Control Center. A swipe down from the upper right side of the screen opens it. She taps and holds, taps "Add a Control," and scrolls until she can add "Open Claude." Claude for iOS is now accessible from her Control Center.

The Action button comes next, and its setup lives in the Settings app. Marta opens Settings, goes into the "Action Button" settings, and swipes until she sees "Controls." She clicks "Choose a Control...", scrolls to "Open Claude," and clicks back into Settings.

Her last stop is the Lock Screen. Tapping and holding it opens Customize Wallpaper, where she taps "Customize" and chooses "Lock Screen." She clicks an empty area on one of the two bottom circular slots, although the other slot would also have worked. Then she scrolls to add "Open Claude" and finishes by clicking "Done" in the top right corner.

Each setup began somewhere different: a swipe for the Control Center, the Settings app for the Action button, and a tap and hold for the Lock Screen. In all three cases, the item she scrolled to and selected had the same name, "Open Claude."